An online bookstore tags manuscripts with Claude Haiku 4.5, and the longest omnibus editions exceed what that model can take in. The developer has been trimming chapters by hand and would prefer to stay in the Haiku family. Claude Haiku 5.5 fits: it is Active on the Claude API under the alias `claude-haiku-5-5`, with a 1M-token context window and 128K max output tokens. Claude Haiku 4.5 offers 200K tokens of context and 64K of output, so the newer model has five times the context and twice the output.

She changes the model identifier from `claude-haiku-4-5` to `claude-haiku-5-5`. Her size check can read the limits from the Models API with a Python SDK `client`:

```python
m = client.models.retrieve("claude-haiku-5-5")
m.max_input_tokens   # context window (int)
m.max_tokens         # max output tokens (int)
```